**Apart from the user profile overhaul, was there anything smaller in PHP SDK 1.18.0 worth knowing? I mostly do workspace admin.**

For workspace work, version 1.18.0 of the Anthropic PHP SDK (anthropic-sdk-php), dated 2026-12-07, had two items: a `user_profile_ids` filter when listing workspaces, and the `storage_capacity_reached` error code on workspaces. Elsewhere, organization skills analytics gained `plugin_id`, and the eligibility list methods got typed errors. The release also carried a performance improvement in the client, which stopped running autoloaders on built-in type names. The `user_profile_ids` filter is available from 1.18.0 onward, so check your installed version before using it.